**`AgentToolContext` is a guardrail, not a sandbox**

`AgentToolContext`, available in the Python, TypeScript and Go SDKs, sets the path policy for tool calls on a self-hosted Claude Managed Agents worker (beta). Its policy covers five file tools: `read`, `write`, `edit`, `glob` and `grep`. The sixth standard tool, `bash`, is exempt. Neither `allowed_roots` nor `read_only_roots` limits what a shell command touches, so treat the confinement as a guardrail for file tools and never as sandbox isolation.